**Question:** I need a fresh signing secret for one of our Anthropic organization webhooks. Do I have to delete the endpoint and create it again from Go?

**Answer:** No, the Anthropic Go SDK has a dedicated beta method for this: `client.Beta.Organization.Webhooks.RegenerateSigningSecret`. Pass it a context, the endpoint's ID as `webhookEndpointID`, and an `anthropic.BetaOrganizationWebhookRegenerateSigningSecretParams` value.

```go
var body anthropic.BetaOrganizationWebhookRegenerateSigningSecretParams
secret, err := client.Beta.Organization.Webhooks.RegenerateSigningSecret(ctx, webhookEndpointID, body)
```

The request is POST /v1/organizations/webhooks/{webhook_endpoint_id}/regenerate_signing_secret. What you get back is a `*anthropic.BetaOrganizationWebhookEndpointSigningSecret`, a type specific to this method and separate from the `*anthropic.BetaOrganizationWebhookEndpoint` that `Get` and `Update` return.